Anthropic agreed in writing to a set of screening conditions for a cybersecurity training simulator. Now two directly contracted clients are waiting, and the developer isn't sure whether those conditions run before or after the name lookup.

For Enterprise Frontier Safeguards (EFS) on Claude Platform, criteria that Anthropic approved in writing are applied first, and the eligibility list is matched afterward. For a customer with a direct agreement, the match then ends one of two ways.

The first client is on the list. It is eligible, the platform can mark its user profile, and the client has nothing to complete with Anthropic. The second isn't on the list, so the platform asks its Anthropic account team and treats that client as a customer without EFS until Anthropic approves it.